A support engineer at a small software company inherits a Mac app with video meetings built into it. Four bug tickets are waiting, each describing a different failure, and she wants a way to sort them before reading any code.

The Zoom plugin for Claude, kept at `partner-built/zoom-plugin` in the `anthropics/knowledge-work-plugins` GitHub repository, includes a troubleshooting guide for the Zoom Meeting SDK on macOS. It groups common issues into four categories: join/start flow errors, delegate callback gaps, custom UI regressions and version drift.

Each category has its own checks, so she can assign every ticket to one. Join/start errors lead to the signature, meeting identifier, passcode and host token. Callback gaps lead to registration order and strong references. Custom UI regressions lead to testing the default UI. Version drift leads to feature-level tests and the API reference map.